**I added the memory tool hoping it would shrink my agent's context during a long run on the Claude API. Isn't that what memory is for?**

No, the memory tool (`memory_20250818`) solves a different problem: cross-session persistence. It operates on external storage that lasts across context windows, so notes an agent writes to `/memories` in one session are available in the next. It gives no help with context growth inside a session. For that, use tool-result clearing (dropping old tool results) or compaction (summarizing the conversation).

Memory comes with two trade-offs. Every read and write is a tool call, which adds overhead. It is also only as good as what the agent chose to save: if the first session leaves sparse or poorly organized notes, a later session falls back to re-reading source documents.